"Fix One Parameter at a Time" is the third of seven key principles in the Intuition Pumps skill, which belongs to Anthropic's bio-research plugin and helps scientists generate research ideas. The principle is worded this way: "Constraints engender creativity, but too many constraints prevent it." A fixed parameter, in the skill's terms, is something in the project that must stay constant.